Where a regulatory regime, the EU AI Act being one example, calls for a formal conformity assessment, a company needs outside legal review and additional technical documentation as a distinct piece of work. An AI impact assessment drafted with Claude does not fill that role. The aia-generation skill in Anthropic's claude-for-legal repository, part of its ai-governance-legal plugin, lists this among the things it does not do.